**Q: What's actually inside the Meerko plugin for Claude?**

Six things are listed. The first is a connector named Meerko, which connects to api.meerko.ai. The other five are components that all use the Meerko MCP server:

- find-leads builds a lead list with verified emails from your ideal customer.
- first-customers starts from your website and finds 10 companies that could buy from you.
- pipeline shows who is interested, booked and won.
- triage-replies sorts new replies by intent and drafts answers for your approval.
- write-sequence drafts a 3-step email sequence.

Meerko's listing on the Claude marketplace describes the product as "the open-source outbound engine", and these components cover finding leads, writing emails, handling replies and tracking progress.